**I've managed brand accounts for years, and reply tools usually end up plugging the product in every thread. I assume the reply skill in the Automations.app Mastodon plugin works the same way?**

Its description says the opposite. The `mastodon-community-reply-drafts` skill, part of the Mastodon Posts Skills - Automations.app plugin in the Claude marketplace, is described by its listing as avoiding unsolicited promotion. It prepares respectful, useful Mastodon reply drafts for user-provided conversations, so the person using it supplies the exchange that needs an answer. Automations.app's listing names two other commitments alongside the one on promotion: the skill preserves the context of the conversation, and it protects the privacy of the people taking part. What it produces are drafts of replies.